Archiving a service account on Claude Platform also ends any Developer API key that acts as that account. Until then, such a key can call the Claude API in a single workspace or, alternatively, in those workspaces where API use is permitted by the service account's role. A key that behaves this way, taking its identity and reach from a service account, is a service account key.